Data residency, spend limits and rate limits need a check on any freshly made Claude Console workspace before it receives traffic, because nothing is copied over from the organization's other workspaces. This matters to a platform adding one workspace per traffic group in order to offer zero data retention on Covered Models under Legacy ZDR. Each of those workspaces is made from the Workspaces page: a first click on "Create workspace" is followed by entering a name, and a second click on "Create workspace" completes it.